**Q: Am I right that `/pre-meeting` calculates almost nothing in its performance and drift tables?**

Yes. In the Portfolio Review tables that this skill from Anthropic's Claude for Financial Advisors plugin produces, returns, benchmark returns, targets and current weights are quoted as the connected system returned them. Only the +/- and Drift cells are derived, each as the difference of the two quoted figures beside it.

A figure that wasn't returned reads "— pending [connector]", and so does any +/- or Drift cell that depends on it. The skill rules out an estimated return and a blank that could read as zero. The fee basis, net or gross, is the one the system stated; otherwise it reads "— basis not stated by [connector]".